Keeping a renewal risk audit consistent with the sales forecast depends on where the basic account facts come from. In Claude Cowork, the renewal date, annual recurring revenue (ARR), and owner should be drawn from the authoritative system, the CRM. The Salesforce connector does this, bringing in the renewal book along with ARR, owners, and whatever executive commitments have been logged there.